When a customer inquiry moves from intake to quoting in the claude-for-manufacturing plugin (repository anthropics/claude-plugins-official), two skills need an agreed data shape between them. `customer-inquiry-intake` produces the data and `quote-build` reads it, as part of chain 1, which is titled RFQ to quote. That agreed shape is written down as its own file, `shared/contracts/intake-form.md`, separate from either skill. It is called the intake form contract, and its version number is 7.